Moving a project from the Messages API to Managed Agents does not shrink the set of models that can take a late system instruction, as long as it runs on the Claude API or Claude Models on Google Cloud (Anthropic managed). Either product works with Claude Haiku 5.5, Claude Sonnet 5.5 and 5.6, Claude Opus 4.8, 5, 5.5 and 5.6, Claude Mythos 5, 5.1 and 5.2, and Claude Fable 5, 5.1 and 5.2. Those are the models for which mid-conversation system messages are available on the two platforms.